**Resumable Messages: platform availability**

Resumable Messages, the feature that lets a paused Claude turn be continued with a token, is in beta on every platform that offers it:

* Claude API
* Claude Platform on AWS
* Claude Models on Google Cloud (Anthropic managed)
* Claude Models on Google Cloud (Google managed)
* Microsoft Foundry
* Amazon Bedrock, except in AWS GovCloud
* Amazon Bedrock (bedrock-runtime), through InvokeModel only and not Converse, also except in AWS GovCloud

The beta header is `resumption-2026-10-08`.